**Questions about a research assistant that stops partway through a search**

*My assistant uses web search through the Claude Messages API and sometimes returns with no final answer. What happened?*

Look at `stop_reason` on the response. Web search is a server tool, meaning the API runs it rather than your code. The API runs server tools inside a server-side sampling loop that has an iteration limit, which defaults to 10 iterations for each request. A response that reaches the limit comes back with `stop_reason: "pause_turn"`, and the turn is unfinished.

*Does `pause_turn` mean that Claude wants my code to run something?*

No. A client tool is one that your application runs, and a stop to call one is always reported as `tool_use`. It is never reported as `pause_turn`, so the handler for a paused turn has no client tool to execute.

*I handled one pause. Is that enough?*

A continuation is a new request, and its response needs the same `stop_reason` check, because the turn can pause again. Any agent loop that uses server tools should handle `pause_turn`, and it should cope with several pauses in a row.

*The assistant also uses the code execution tool. Does that change the continuation?*

It adds one item. When the paused response includes a `container`, put that container's ID on the continuation request so that the turn keeps its files. A web search response with no `container` needs no ID.

*Does the beta Resumable Messages feature matter here?*

Yes. When a request enables it, the paused turn is continued with the response's resumption token. Without it, you send the response's `content` back unchanged as an `assistant` message, with the same `tools` and no user message after it.